**Decision guide: where to begin with Anthropic's "Real world prompting" course**

Three questions settle whether "Real world prompting", a course in Anthropic's anthropics/courses repository on GitHub, is the right next step and where to open it.

*Do you match the intended audience?* Anthropic built the course for experienced developers with some prior exposure to prompt engineering. It is aimed in particular at people who have worked through Anthropic's "Prompt engineering interactive tutorial".

*Have you completed that tutorial?* If the answer is no, Anthropic strongly recommends that you go through it before continuing. The reason it gives is that the tutorial explores various prompting techniques in depth and pairs them with hands-on exercises. "Real world prompting" then teaches how to build key techniques into complex, real world prompts. If the answer is yes, you belong to the group the course was particularly designed for.

*Are you tempted to skip ahead to one lesson?* A developer working on a support assistant might want to open the fifth lesson, "Customer support bot prompt walkthrough", right away. Anthropic's recommendation is to start from the beginning, with the lesson called "Prompting recap". Each lesson builds on key concepts that earlier lessons teach, so the fifth lesson rests on material from the ones before it.